Before replacing a lesson-planning assistant with a new one, Chloe, a developer at a tutoring company, wants a record of which Claude model the old agent used and how it was set. Her parser expects the model to be a plain string.

In Anthropic's example response for the beta Archive Agent endpoint of Claude Managed Agents on Amazon Bedrock (`POST /anthropic/v1/agents/{agent_id}/archive`), `model` is an object with four keys:

```json
"model": {
  "id": "us.anthropic.claude-sonnet-5-5",
  "effort": {
    "type": "low"
  },
  "inference_geo": "inference_geo",
  "speed": "standard"
}
```

The model identifier sits in `model.id`, here `us.anthropic.claude-sonnet-5-5`. The `effort` value is itself an object, so Chloe reads `model.effort.type` to get `low`. The `speed` key holds a string such as `standard`, and `inference_geo` is also present. She updates her parser to treat `model` as a nested object and stores all four values.